An editorial team notices that their style-guide skill in Claude gives different instructions than last week, and the managing editor wants to know when the copy that everyone receives was changed.

That copy is the skill's served version, the version members get. The Compliance API activity feed records a change to it as `claude_skill_served_version_updated`, whether an administrator or the owner chose a version, a saved version became the served one, or an accepted library submission was published into the skill. Filtering on that type alone can miss the answer, because a new version that is served as soon as it is saved may appear only as `claude_skill_version_created`. The query should ask for both:

```
GET /v1/compliance/activities?activity_types[]=claude_skill_served_version_updated&activity_types[]=claude_skill_version_created
```

For a skill that works as a plugin, the types to request are `claude_plugin_served_version_updated` and `claude_plugin_version_created`.